The `claims` field of a `FederationRuleMatch` object in the Claude API is one of three fields, along with `subject_prefix` and `condition`, of which at least one is required. There is an exception for one kind of entry. An `iss` entry in `claims` that equals the issuer's own `issuer_url` does not meet the requirement, because it narrows nothing about which incoming JWTs (JSON Web Tokens) qualify.